**The two block types that carry Claude Opus 5.6 updates**

`text` blocks and progress-update `thinking` blocks divide the work of reporting progress. Claude Opus 5.6 puts its plan and most short updates in `text` blocks, and longer updates in progress-update `thinking` blocks. Displaying both takes two steps. First, send this setting with the `thinking-display-updates-2026-08-18` beta, so that the progress-update blocks, empty by default, hold summaries:

```text
thinking: {"type": "adaptive", "display": "updates"}
```

Second, show users all `text` blocks along with each `thinking` block that has text.